A data engineer at a grocery-delivery service pipes Activity Feed exports from the Compliance API through a cleanup script before storing them. Afterwards some Access Transparency rows fail a check, and she wonders whether the unrelated activity rows mixed into the file are to blame.

They are not. `axt-verify events FILE`, a command of Anthropic's open-source verifier for the transparency log (beta), skips rows of other activity types and does not fail them.

For Access Transparency events, the verifier rebuilds the leaf, the log entry for that event. It exits with status `1` when the leaf cannot be rebuilt. Examples include a documented field that is not a string, a field name that appears twice, and a `type` that is missing or is an unrecognized variant of an Access Transparency type. Status `1` is a verification failure, so she should keep the output and report it as a security finding.